**Q: Our Go service is still on SDK 2.16.0. How do I start a Managed Agents session tied to a specific agent version, and is anything different for us compared with newer releases?**

Pinning works through `anthropic.BetaManagedAgentsAgentParams`, which carries the agent's ID and version. You pass it as the typed variant of `anthropic.BetaSessionNewParamsAgentUnion` when calling `client.Beta.Sessions.New` (Claude Managed Agents is beta). On Go SDK releases after 2.16.0 it reads:

```go
Agent: anthropic.BetaSessionNewParamsAgentUnion{
    OfBetaManagedAgentsAgent: &anthropic.BetaManagedAgentsAgentParams{
        ID:      agent.ID,
        Version: anthropic.Int(agent.Version),
    },
},
```

One spelling changes for you. Go SDK 2.16.0 and earlier name the union field `OfBetaManagedAgentsAgents`, with a trailing "s", so use that form until you upgrade. When no particular version is needed, `OfString: anthropic.String(agent.ID)` references the agent by ID alone.